**Q: Basic Zoom Cobrowse sessions work now. What's next?**

The Cobrowse SDK get-started guide in the Zoom plugin, part of Anthropic's knowledge-work-plugins repository, lists three next steps after basic integration of the Zoom Cobrowse SDK: configuring privacy masking, setting up annotations, and implementing Bring Your Own PIN. The guide links each one to a section of a `features.md` reference, at `features.md#masking`, `features.md#annotations` and `features.md#byop` respectively. These follow the guide's four basic steps, which are getting SDK credentials, setting up a token server, integrating the customer SDK and setting up the agent view. The guide also links Zoom's Cobrowse docs at https://developers.zoom.us/docs/cobrowse-sdk/get-started/.